**`inferenceCredentialHelper` headers versus `inferenceCustomHeaders`**

In Claude Desktop on 3P (third-party mode), `inferenceCredentialHelper` names an executable that prints the inference credential, and it is also the right place for tokens and for header values that differ per user. The script prints JSON with a `headers` field:

```json
{"token": "...", "headers": {"Name": "Value"}}
```

Such values should stay out of `inferenceCustomHeaders`, the key for extra request headers, because that key is stored and distributed as plain configuration. If both define a conflicting header, the helper script's header takes priority.